A recipe planning app alerts its developer whenever a retry after a refusal shows no discount. One evening the alert fires on a retry whose credit token was accepted, and she starts looking for a bug in her retry code.

There may be no bug. The app uses fallback credit, a Claude Platform beta enabled with the header `fallback-credit-2026-07-01`. A refusal carries a credit token, and redeeming it on a retry moves tokens from `cache_creation_input_tokens` to `cache_read_input_tokens` in the retry's `usage`, so they are billed as cache reads rather than writes. The amount moved can be zero even when the token was redeemed. One such case is when the fallback model, the one serving the retry, already holds the prompt in its cache.

Her alert should therefore not treat a zero amount as proof that redemption failed, since a redeemed token with zero credit is a valid result.